Changing the output style from a cloud session, from another kind of headless session, or over Remote Control was among the uses covered by a command that Claude Code gained on September 11, 2026. With version 2.1.269, a user could see which output styles exist and move to a different one through a single slash command, written `/output-style [name]`.